Comparing cloud sandbox support across the Claude API, Claude Platform on AWS and Claude Models on Google Cloud (Anthropic managed) turns up no variation. Each shows a status of Beta and model coverage of all models. A cloud sandbox is the isolated Linux container created for an agent session, and the API providing it on those three platforms is the Claude Managed Agents API.